**The smallest rule for a Claude Tag Bundle**

A network rule for a Claude Tag Bundle answers two questions: which requests it covers and what happens to them. The covered requests go in an object holding a `hosts` array, for example `{"hosts": ["example.com"]}`, under the key `match`. The outcome goes in an object such as `{"type": "allow"}` under the key `action`. A host entry like `*.example.com` does not cover `example.com` itself. These two keys form the complete minimal body for Create Bundle Domain, a beta endpoint of the Claude API.